**I copied `.await?` from my `Upload::from_path` line onto `Upload::from_bytes`. Shouldn't the two constructors work the same way?**

They differ on exactly that point. In the Anthropic Rust SDK (beta), `Upload::from_path()` reads a file from disk and has to be awaited. `Upload::from_bytes()` works on content already in memory, takes a file name as its second argument, and is not awaited, so drop the `.await?` there:

```rust
// From disk:
let upload = Upload::from_path("report.pdf")
    .await?
    .content_type("application/pdf");

// From memory:
let upload = Upload::from_bytes("Crabs walk sideways.", "notes.txt").content_type("text/plain");
```

What the two share is `.content_type(...)`, which sets the type, for example `"application/pdf"` or `"text/plain"`. Either result goes to `client.files().upload(upload).await?`.